A 1-hour TTL (time-to-live) on a Claude prompt cache entry fits requests that share a prefix and start 5 to 60 minutes apart. Typical cases are a user who replies after 20 minutes and an agentic side-task that runs between reads. Outside that range, the 2× write price doesn't pay off. Inside it, Claude Fable 5.2, Claude Fable 5.1, Claude Mythos 5.2 and Claude Mythos 5.1 usually have a cheaper route: keep the 5-minute TTL and refresh the entry with a `max_tokens: 0` keep-alive request.